Custom visuals, Claude's beta inline diagrams and charts, have conditions when a conversation is shared. If a Claude chat is shared, its visuals render for the recipient only on web and desktop, and the recipient must be logged in to view them. Cowork has no such sharing: Cowork sessions run locally, so visuals created there don't render for others through a share link.